**A removal-only update may leave old repository names in a Bundle**

For an organization that stores data outside the US, a request that does nothing but remove entries doesn't refresh the names a Claude Tag Bundle keeps for its repositories. The same is true when the organization uses a customer-managed encryption key (CMEK), might use one, or couldn't be checked for one. A request with no changes never refreshes them. Each kept name dates from the last change to its list and affects when a former name is accepted. The Claude Tag API, a beta for Claude Enterprise organizations only, calls these stored names.